# How to Call Get Invite in the Claude API with curl

Get Invite is a beta organization endpoint of the Claude API that fetches an organization invite by its ID. These steps build the request from a shell with curl.

**Step 1: Put the invite's ID in a variable.** The endpoint needs one path parameter, `invite_id`. It is a string, and it identifies the Invite that you want. The command below reads it from the shell variable `INVITE_ID` and appends it to the end of the URL.

**Step 2: Make the API key available.** The command reads the key from `ANTHROPIC_API_KEY` and sends it as a bearer token, meaning that the key follows the word `Bearer` in the `Authorization` header: `Authorization: Bearer $ANTHROPIC_API_KEY`.

**Step 3: Decide on the version header.** Get Invite accepts `anthropic-version` as a string header, and it is optional. The reference example includes it with the value `2026-10-21`.

**Step 4: Send the request.**

```bash
curl https://api.anthropic.com/v1/organizations/invites/$INVITE_ID \
    -H 'anthropic-version: 2026-10-21' \
    -H "Authorization: Bearer $ANTHROPIC_API_KEY"
```

Notice the quoting. The authorization header sits in double quotes so that the shell substitutes the value of `$ANTHROPIC_API_KEY`. The version header contains no variable, so single quotes work there.

**Step 5: Read the result.** A successful call to Get Invite returns a `BetaOrganizationInvite` object, which the reference example shows as JSON with HTTP status 200.